# Troubleshooting: "Browser connection limit reached" in the MCP Inspector web client

**Symptom.** You have several tabs of the MCP Inspector web client open, the graphical interface that `npx @modelcontextprotocol/inspector` starts by default. One tab stops working and opens the **Active Sessions** list with the warning **Browser connection limit reached**.

**Cause.** Browsers permit six HTTP/1.1 connections to a given host, and all tabs of the same origin draw on that one pool. The Inspector is built around this limit: a tab keeps exactly one event stream open to the Node backend, and every session the tab opens travels over that stream. A session here is an MCP connection that the backend holds open. With enough tabs, the pool can still run out. The browser does not fail further requests at that point. It queues them, and a tab that detects the queuing raises the warning.

**Fix.** Close another Inspector tab. Until you do, the affected tab cannot operate properly. The warning goes away once the queued request completes.

**Cleaning up afterwards.** After a tab closes, the backend keeps its session for 60 seconds and then closes it. To end a session sooner, use **Terminate** in Active Sessions. The list and the terminate action correspond to two backend routes:

```
GET /api/mcp/sessions
DELETE /api/mcp/sessions/<id>
```

The first returns the sessions and the second terminates the one with the given ID. Both need the session token, the per-launch token contained in the URL that the launcher prints, just as every other `/api` route does.